An IT lead is told to hook the finance team's systems up to Claude and wants to know which system feeds which task before she requests access.

The README of Anthropic's Finance & Accounting plugin suggests four kinds of connection, added as MCP servers in `.mcp.json`:

- An ERP or accounting system, such as NetSuite or SAP, pulls trial balances, subledger data and journal entries automatically.
- A data warehouse, such as Snowflake or BigQuery, serves financial queries, variance analysis and historical comparisons.
- Spreadsheet tools, such as Google Sheets or Excel, support workpaper generation, reconciliation templates and financial model updates.
- A business intelligence (BI) platform, such as Tableau or Looker, supplies dashboards, KPIs and trend data for variance explanations.

The product names are given as examples of each category.